**The chat has a tag, so why is its spend in the no-project row?**

*My understanding was that tagging a chat is enough to get its cost attributed.*

A tag on a chat or session doesn't place it in a project. When a Usage and Cost Analytics API report is grouped by both project and project tag (beta, header `analytics-usage-cost-2026-08-24`), usage outside a project goes to rows with no project ID even if its chat or session is tagged, and those rows carry no tag value.

The same rows also collect, among other things:

- usage from products that don't record a project;
- most usage from before reporting by project was available to your organization;
- some usage that had no project assigned when it occurred, although its session has a project.